**Callback port** and **Callback host** belong to the **OAuth (pre-registered app)** option for connectors in Claude for Government, found under Config > Integrations. Release 2026.10.14.2 added them. They exist for sign-in providers that accept the redirect only on a registered port or host. Both values are recorded by the Compliance API.